**I'm new to this tool and figured Tenable Hexa AI was only for heavy analysis. It wouldn't handle chores like tagging assets, would it?**

It does handle them. The Claude Marketplace listing for Tenable Hexa AI says the product eliminates friction-heavy manual work and executes routine operations in seconds, and it gives asset tagging and dashboard creation as its two examples. The listing describes this as completing manual tasks "with machine speed." This sits beside the more analytical capability, in which Hexa AI uses Claude Mythos to find vulnerability chains in scan data. The "in seconds" timing is the listing's claim for the product, which is the agentic AI engine of the Tenable One Exposure Management Platform.